`/v1/tunnels` on the Claude API is the endpoint that new MCP tunnel integrations should call. It is used with a beta header and with a WIF token that carries the `workspace:manage_tunnels` scope. The header is:

```
anthropic-beta: mcp-tunnels-2026-06-22
```

This endpoint supersedes the deprecated Admin API endpoint `GET /v1/organizations/tunnels/{tunnel_id}`, whose older header value `mcp-tunnels-2026-05-19` and `org:manage_tunnels` scope are for existing integrations during the migration window.